**Q: I found a Braze entry in the Claude marketplace. Who is it for, and what would I do with it?**

The Braze connector is meant for Braze marketers. Its listing in the Claude marketplace, at claude.com/marketplace/plugins/braze, names three uses: answering questions, analyzing trends, and providing insights. A connector here means an add-on that gives Claude access to a set of Braze tools, and the listing offers an "Add to Claude" link for adding it. The tools it exposes cover areas such as campaigns, canvases, catalogs, events, KPIs, templates, and the media library. Most of the listed tools read information, and write support is limited.